**Do marketplace plugins get scanned?**

No. Skill scanning in Claude Desktop on third-party (3P), in which a model checks user-added skills and plugins for signs of malice, leaves out plugins that come from marketplaces and from your organization plugins directory. The skills bundled inside those plugins aren't scanned either. If you're an administrator and don't want people pulling in unscanned plugins from sources of their own choosing, you can stop users from adding their own marketplaces. Version matters for one more category: before Claude Desktop 20.10192.0, the app doesn't scan plugins that users upload, while 20.10192.0 and later versions do scan them.